The `required` array in a strict tool's schema does not have to list every property. Under strict tool use on the Claude API, a `get_weather` tool can define both `location` and `unit` while setting `"required": ["location"]`. In a Python SDK example where `claude-opus-5-6` is asked about San Francisco's weather, the validated input at `response.content[x].input` holds only the location:

```json
{
  "type": "tool_use",
  "name": "get_weather",
  "input": {
    "location": "San Francisco, CA"
  }
}
```